Local session data that covers just two products, Cowork and Claude Code, and is kept for 30 days is what the Compliance API provides to an organization with HIPAA readiness enabled. Local here means sessions on users' machines. A separate setting removes sessions from the results altogether: the Compliance API does not capture any session that ran under zero data retention.